Being able to manage encryption keys doesn't always make you the person Anthropic emails when your organization's key is revoked or disabled. In two environments, the email usually goes to the individual who completed the organization's setup: Claude Models on Google Cloud (Anthropic managed) and Claude Platform on AWS. The notice concerns the customer-managed key (CMEK), which the organization keeps in its own key management service and gets through Enterprise Data Controls or Enterprise Frontier Safeguards, a beta offering.